A warehouse inventory system in Java needs its nightly job to use a different project and workspace than the host's environment names. Other services on the host depend on those variables, so changing them is off the table.

The job calls Claude Models on Google Cloud (Anthropic managed), the Claude API operated by Anthropic and reached through a Google Cloud project. In its beta SDK clients, values set in code take priority over the environment. Java sets them on the backend builder:

```java
GoogleCloudBackend.builder().fromEnv()
    .project("inventory-nightly")
    .workspaceId("wrkspc_...")
```

`GoogleCloudBackend` comes from `com.anthropic.googlecloud.backends`. C# and Rust have their own places for the same override. A C# program sets `Project` and `WorkspaceId` on `GoogleCloudClientOptions`. A Rust program calls `.project()` and `.workspace_id()` on `google_cloud::ClientBuilder::from_env()`.